An administrator at a game studio configured the team's default model to start with modest thinking. Chats follow the setting, but one programmer's Code sessions keep opening at a different level, and the administrator can't see why.

The programmer's own Claude Code setup is the place to look. In Claude Desktop on third-party (3P), the `defaultModelEffort` key sets the effort level that the default model starts at. In Code, two things take priority over that key: the `CLAUDE_CODE_EFFORT_LEVEL` environment variable and `effortLevel` in Claude Code's settings. If either is present, it wins over `defaultModelEffort`.

The programmer can remove the variable or setting to fall back to the configured start. If the administrator wants a firm ceiling instead, `maxEffort` on the model's `inferenceModels` entry also limits Claude Code's own effort settings in Code sessions.